Holding working credentials is enough to approve a tool call in Claude Managed Agents, with no human involved. A script with access to a self-hosted worker's cloud credentials, a Claude API access token or an API key is able to answer the approval for a call of its own. The event that it sends is `user.tool_confirmation`, the same one a client sends after asking its user. Seeing that event processed in the session shows that an answer arrived, and it does not prove that a person gave it. Developers should deny scripts access to all of these credentials.